**In my rotation job, the line after the Claude Tag update call disables the previous key at the vendor. The update returned successfully, so the switch is done, isn't it?**

Not necessarily. A successful update to a Bundle credential, the stored secret that Claude Tag uses when Claude calls an outside service from Slack, doesn't mean the new value is in use yet. Claude Tag begins using it within about a minute. Put a delay of a few minutes between the update and the revocation at the vendor.

You don't need to wait for Claude's running tasks to finish, because the new secret also reaches work that's already in progress. This applies to the Claude Tag API, which is in beta and available only to Claude Enterprise organizations.